**Why an overdue list can be wrong: the invoice-chase skill**

Invoice-chase is a skill in Anthropic's small-business plugin, published in the GitHub repository anthropics/knowledge-work-plugins. Its reference file, gotchas.md, catalogs known failure modes in chasing overdue invoices across QuickBooks, PayPal, Stripe and Airwallex. Several of them share one cause: a record looks like a debt when it is not one, or is counted twice.

*Records that are not real customers.* Some QuickBooks setups keep internal billing accounts or test records in accounts receivable (AR), the list of money that customers owe. Before drafting, the skill has Claude filter out customers whose email domain matches the owner's domain and flag any customer name that contains "Test," "Internal," or "Demo."

*Payments the check cannot see.* The skill cross-references overdue invoices against PayPal, which reveals PayPal payments only. A customer who paid by check or ACH bank transfer may still show as overdue in AR. Claude is told to write "PayPal history only — check/ACH payments not verified" in the summary and let the owner confirm before sending.

*One invoice in two systems.* With Stripe enabled, a customer found in both QuickBooks AR and Stripe's overdue list may represent a single invoice. The matching order is invoice number first and, if no number matches, amount plus due date. An uncertain case is flagged to the owner, and only one reminder goes out.

*Voided invoices.* In Airwallex, a voided invoice keeps `payment_status: UNPAID`, so a list filtered on payment status alone contains invoices that nobody owes. The skill's remedy is to pass `status: FINALIZED` as well, or to drop every row whose `status` is `VOIDED`.